**`thinking_tokens` is a share of `output_tokens`**

`thinking_tokens`, found under `usage.output_tokens_details` in a Claude API response, counts the tokens used for thinking. They form part of `output_tokens`, so the two figures should never be added together. For a turn with 595 output tokens and 99 thinking tokens, as in one run on Claude Opus 5.5, the output total is 595. The thinking also has a second appearance: it returns as input on later requests in the same conversation.